Ingrid leads a newsroom's fact-checking desk and keeps pasting the same style reminders into her team's channel. She would rather adjust how Claude works in that channel once, but she can't remember where the settings live.

Claude Tag has a command that fetches the link. In the channel, she sends it with no other words:

```text
@Claude !configure
```

Claude replies in the thread with a link to that channel's Configure page on claude.ai. On that page she tailors how Claude works in the channel, for example by editing its channel instructions. The **Configure** link in the footer of any Claude reply opens the same page, so either route works.

There are two exceptions. In a DM, Claude links to Claude Tag admin settings instead, and `!configure` doesn't work in a Slack Connect channel shared with another company.